**Q: I renamed a project folder on my laptop and now Claude can't see my files. Doesn't it track the folder itself?**

No. When you connect a folder on your computer to a Claude session that runs in the cloud, Claude reaches that folder by its location. A new name or a new parent folder changes the location, so Claude looks in the old place and finds nothing there.

There are two ways back. On a Mac with macOS 14 or later, Claude Desktop can spot the folder at its new location and ask whether to keep it connected. If it doesn't ask, connect the folder to the session again from where it now lives.